A team that tunes field wording in a big JSON output schema may notice slower responses from Claude structured outputs after each deployment. Every revision counts as a change, even if only `description` text moved, and the Claude API then has to process the schema again before Claude starts. The same pause can return later with no revision at all. This pre-run work is called schema compilation, and large schemas are the ones where it can add latency.